The MCP, computer use and browser use toolsets need care when you update a tool list for Claude Sonnet 5.6. In Python, a blanket edit such as `[{**tool, "strict": True} for tool in tools]` marks every entry in the list, and those three toolsets don't accept the mark. Leave them as they are, and limit the change to tools that actually need strict tool use, which the Claude API enables with `strict: true`.